Three Python statements are enough to remove an end customer's user profile from Claude Platform for good and print the ID that was removed. In the snippet below, `profile_id` holds the `uprof_` ID you saved at creation time.

```python
client = anthropic.Anthropic()

deleted = client.user_profiles.delete(profile_id)

print(deleted.id)
```

What gets printed is the same ID you passed in, since the Claude API echoes it in a response whose `type` is `user_profile_deleted`. You can't reverse the result. The Anthropic Python SDK method doing the work is `delete` on `client.user_profiles`.